Safety data summaries at a chemical distributor come from an agent, and a staff member keeps replying "you missed a column, try again" until the file is right. The developer has started scripting those replies in a loop.

Claude Managed Agents (beta) has a feature for this, called an outcome. An outcome turns a session from conversation into work. The developer states what "done" looks like in a rubric, a Markdown list of gradeable criteria, and sends it in a `user.define_outcome` event. The harness then runs an iterate -> grade -> revise loop without further prompting.

The loop stops in one of three ways: the artifact meets the rubric, the count reaches `max_iterations` (default 3, maximum 20), or the work is interrupted. Because two of those endings don't mean success, the developer shouldn't treat a stopped loop as proof that the rubric was met.